The `daily-production-report` skill in the Claude for Manufacturing plugin tells Claude to find the plant setup first. Claude runs this command from the task's own folder and never uses `cd` to move into the plugin:

```
python3 -I <this skill's folder>/../../shared/scripts/plant_setup.py find
```

Claude then does the script's `setup_page_first` step, reads the plant profile at `profile_path`, and reads any rate at `rates_path`, following `../../shared/replies.md`.